**Q: I'm new to this and a bit nervous. If I add the Railway connector to Claude, it has to check with me before anything destructive, and it can only reach what my own account can reach. Is that right?**

Both parts are right. In the Railway connector, destructive actions are gated behind explicit confirmation, meaning that such an action has to be explicitly confirmed before it goes ahead. The second limit concerns reach: everything the connector does is scoped to the projects and workspaces that your Railway account can access. A project or workspace that your account cannot access is therefore outside the connector's scope as well.